**A hosted site instead of a code export**

An agent-built site can take the form of exported code that its owner must maintain, or of a real website backed by production hosting and a content management system. The second form is what an agent produces on Webflow, with no need for a newcomer to learn the platform beforehand. Both claims come from the Webflow listing on the Claude marketplace.